**How to fill in the determination and supplier fields of a supplier-caused flag**

In Anthropic's claude-for-manufacturing plugin, the `root-cause-capa` skill emits a payload called the supplier-caused flag, and `supplier-quote-request` receives it as part of Chain 5. These steps cover the first two blocks of contract version 2.

1. State the basics. `contract_version` (an integer), `site` and `ncr_ref`, which points to the originating NCR (nonconformance report), are all required.
2. Pick a `determination` from `supplier_caused`, `supplier_contributing` or `not_supplier_caused`, and a `confidence` from `high`, `medium` or `low`. Both enums are required.
3. Set the boolean `is_leading_candidate` to record whether this causal chain ranked first or lower, and list the other candidate causes with their standing in `competing_candidates`. Neither may be omitted.
4. Add `capa_ref` if the 8D corrective-action report has been drafted. It may be null and is marked "Degrades".
5. Identify the part and vendor with `part_number` / `part_number_verbatim`, `supplier_id` / `supplier_id_verbatim` and `supplier_name`, all required.
6. Supply `part_revision`. The field is nullable, yet it is required for sourcing.
7. Include what is known about the delivery. `lot_number` (the implicated material lot), `purchase_order` (the PO the lot arrived on) and `qty_affected` are marked "Degrades". Whenever `qty_affected` is given, `uom` must accompany it. `received_at` is optional.

The contract's own worked example opens like this (an excerpt):

```yaml
contract_version: 2
site: Fairview

determination: supplier_caused
confidence: medium
is_leading_candidate: true
competing_candidates:
  - "Tool wear on cell B, ranked second. Supported by the tool-change interval; contradicted by the same tooling running 4402 in spec that week."
```

Here the supplier explanation ranked first at medium confidence, and a second-ranked alternative crosses the handoff along with it.